**Q: Just launched my first Claude agent. What's the very first cost change to make, and what comes right after?**

Begin with prompt caching. It costs nothing in quality and makes responses faster. Anthropic's tests saw a research agent's cost fall by a factor of 4.8 to 7.2 and a small triage agent's cost fall by 83% to 86%.

Second, choose how long the cache lasts. The default is 5 minutes, and a 1-hour duration is the alternative. Writes bill at 1.25x the input price for 5 minutes and 2x for 1 hour, so the choice turns on how often pauses occur. When 1 turn in 10 followed a pause, the 5-minute default cost 54% more than the 1-hour duration. At 1 turn in 20, the two cost about the same.